Billing in arrears is how Claude in Microsoft Foundry charges: you use Claude first and pay afterward. Usage is denominated in Claude Consumption Units (CCUs) and invoiced monthly on your Azure bill. CCUs differ from prepaid credits. A customer holds no CCU balance and makes no CCU commitment.